**What exactly counts as a "downgrade" for preserved thinking? An older or smaller model?**

Neither age nor size defines it. A downgrade is any mid-conversation switch to a model that can't read the thinking blocks the earlier model produced. Claude Fable 5.1 to Claude Opus 5 or Claude Fable 5 qualifies. So do Claude Fable 5.1 to Claude Opus 5.5 and Claude Opus 5.5 to Claude Sonnet 5.5, although the last pair shares a version number.

In each case, the API drops the unreadable blocks for that request with the reason `model_binding_mismatch`, which is reported when the preserved-thinking beta header is on. The request returns 200 whether `prefix_mismatch_behavior` is `"error"` or `"drop_block"`, because the model check has no error setting.